**`sandbox.network.deniedDomains` and `WebFetch(domain:...)` deny rules**

An entry in `sandbox.network.deniedDomains`, or a `WebFetch(domain:...)` deny rule, is what to remove when Claude Code's sandbox network proxy refuses a request with the reason `host is on the deny list`. The host is the website or server that a command under Bash sandboxing tried to reach. Take it off the `sandbox.network.deniedDomains` list, or delete the `WebFetch(domain:...)` deny rule that covers it.